Tool authentication is what Anthropic's Zero Trust for AI Agents guide calls the easiest way to control tool access outside the agent level. It names two forms: certificate-based authentication on an API interface, and short-lived tokens bound to the identity of the calling agent. One option is excluded outright. The guide states that static API keys are not acceptable for tool authentication, even at the level it calls Foundation.